**Tool checklist for a Claude Sonnet 5 → 5.5 move**

*Our agent uses computer use plus the advisor tool, with Claude Opus 4.8 advising. We call the Claude API directly. What needs attention?*

Both tools do. At the launch of Claude Sonnet 5.5 on September 28, 2026, each had a change that could break code written for Claude Sonnet 5.

For computer use, the earlier `computer_20251124` tool was not accepted with Claude Sonnet 5.5 on the Claude API or on Claude Models on Google Cloud (Google managed). Your direct API calls fall under that restriction.

For the advisor tool, Claude Opus 4.8, Claude Opus 4.7, and Claude Sonnet 5 were all rejected as advisors. Your current advisor is on that list, and substituting either of the other two would be rejected as well.